A logistics dashboard needs a status line for every shipment note that was sent to Claude in a bulk job, whether or not an answer came back. The developer's first draft handles only good answers and silently skips the rest. With the Message Batches API in the Anthropic C# SDK, each item from `client.Messages.Batches.ResultsStreaming` has a `Result` with four methods for picking the outcome: `TryPickSucceeded`, `TryPickErrored`, `TryPickCanceled` and `TryPickExpired`.

```csharp
// client is an AnthropicClient; batch has ended
await foreach (var item in client.Messages.Batches.ResultsStreaming(batch.ID))
{
    if (item.Result.TryPickSucceeded(out var ok))
    {
        Console.WriteLine($"{item.CustomID}: succeeded");
    }
    else if (item.Result.TryPickErrored(out var failed))
    {
        Console.WriteLine($"{item.CustomID}: {failed.Error.Error.Type.Raw()}");
    }
}
```

This loop covers success and error. To report canceled and expired requests on the dashboard too, she adds branches for `item.Result.TryPickCanceled` and `item.Result.TryPickExpired`.